**Q: What identifier should my sync job hold on to so it never loses track of a Claude Tag channel?**

Hold on to Slack's own workspace and channel IDs. The Claude Tag API (beta, Claude Enterprise organizations only) assigns `slch_` IDs to channels and `slws_` IDs to workspaces, but these can change after a removal and new setup, or when a channel's record is replaced. The old ID then returns `404`.

A channel object carries Slack's IDs in its `slack` field, as `workspace_id` and `channel_id`. Key your records by those. When a saved `slch_` ID stops working, call List Slack Channels with `slack_workspace_id` and `slack_channel_id`. One item in the result means that the channel is set up under those IDs, and that item holds its current ID.